**A workaround you repeat, or an override on the project**

Later Terraform applies matter when an organization-only policy, `constraints/iam.allowedPolicyMemberDomains`, covers the Google Cloud project for customer-owned storage in Enterprise Frontier Safeguards (EFS, in beta). One option overrides that constraint after you enforce `constraints/iam.managed.allowedPolicyMembers` on the project with your organization plus the required accounts. The other removes the constraint, applies the setup file and reinstates it, and you must do so again whenever an apply adds or replaces a grant. That remove-and-restore method is called forcing account access.